**Q: What's the bare minimum I have to put in gateway.yaml for the Claude apps gateway? I'd like to skip anything I don't need yet.**

Five sections must be present in every Claude apps gateway `gateway.yaml`:

- `listen`: bind address, public URL and TLS termination
- `oidc`: your identity provider and who may sign in
- `session`: the bearer tokens the gateway mints
- `store`: the PostgreSQL database
- `upstreams`: where inference goes

All the remaining sections, such as `telemetry`, `pricing` or `managed`, are optional. When you leave an optional section out, the gateway uses that section's defaults, so you can begin with only these five.